# Doing less work and printing less text: two economies of programmatic tool calling

Tool workflows spend resources on the calls they make and on the data they place in the model's context. Programmatic tool calling on the Claude API can reduce both, because Claude writes Python that runs in a code execution container and calls the developer's tools itself. It requires the code execution tool at `code_execution_20260120` or later and a supported model, such as `claude-opus-5-6`. Claude Haiku 4.5 accepts that tool version but does not support the feature.

In these scripts a tool is an awaited function with one dict parameter. A plain text result is used as is, and a JSON result goes through `json.loads`.

**Fewer calls.** A loop can quit at the first success:

```python
for endpoint in ["us-east", "eu-west", "apac"]:
    status = await check_health({"endpoint": endpoint})
    if status == "healthy":
        print(f"Found healthy endpoint: {endpoint}")
        break
```

If `eu-west` is the first healthy endpoint, `apac` is never checked. A branch saves work in a similar way, by letting one result select the next tool:

```python
path = "/tmp/example.txt"
file_info = json.loads(await get_file_info({"path": path}))
if file_info["size"] < 10000:
    content = await read_full_file({"path": path})
else:
    content = await read_file_summary({"path": path})
print(content)
```

A size of exactly 10000 takes the summary branch, since the test is a strict less-than.

**Less text.** Large outputs such as logs can be filtered before they reach the context window:

```python
log_text = await fetch_logs({"server_id": "srv-01"})
errors = [line for line in log_text.splitlines() if "ERROR" in line]
print(f"Found {len(errors)} errors")
for error in errors[-10:]:
    print(error)
```

However long the log is, this script prints one count and at most ten lines.